**Should I file a bug? I moved to the latest Anthropic Python SDK this morning and my notebook acts as if the new functionality doesn't exist.**

Hold off on the bug report until you've checked one thing. When you've upgraded `anthropic` to the latest version and the new features you expected aren't showing up, the likely cause is that your Python environment is still using an older version. Ask the running process directly, from a cell in that same notebook:

```python
import anthropic

print(anthropic.__version__)
```

This prints the SDK version in use at runtime. An older number than the one you upgraded to confirms the diagnosis: the notebook isn't running the new release, and the environment is what needs fixing.